To branch on who started a session, the callback that issues assertions for a self-hosted Claude Managed Agents server can compare two strings. An issuer of `cma` paired with a subject of `server` marks a session created with the server API key. With single sign-on, the issuer is the caller's `issuer_url`, such as `https://login.example.com/oauth2/default`, and the subject is that caller's own. Both strings are in `principal`, part of the `oauth_exchange` request body.